**Why a differently named plugin server counts as a duplicate**

A Model Context Protocol (MCP) server bundled in a plugin can have its own name and still be treated by Claude Code as a copy of a server you configured. That happens when it targets the same URL or command as an enabled, higher-precedence server, and claude.ai connectors are compared the same way. This is matching by endpoint. Servers at local, project and user scope are compared with each other differently, using matching by name.